**Where Lindy's team found Claude strongest**

Lindy's team, which builds an AI agent automation platform and implemented Claude Sonnet 3.5 as its default model, found Claude particularly strong at handling deeply nested data structures that require nuanced reasoning. Anthropic's case study of Lindy also names two areas where other models struggled and that became Claude's strengths on the platform: calendar handling and natural language conditions.